Retrieve a Memory Store (`GET /v1/memory_stores/{memory_store_id}`), the Claude API's beta endpoint for fetching a Claude Managed Agents memory store, accepts three headers, each marked optional. `anthropic-version` is a string. `anthropic-beta` is an array of AnthropicBeta values. `anthropic-workspace-id` is a string. A memory store is a named container for agent memories, scoped to a workspace.